**Two costs hidden in a response that succeeded**

A travel assistant on Claude Sonnet 5.5 overwrites the destination in the first message and resends the old thinking blocks, with the beta setting `prefix_mismatch_behavior` unset. The Claude API may answer normally. If it does, the developer pays for those blocks as input, and the model builds on reasoning written about the former destination. The same can happen on Claude Haiku 5.5, Claude Opus 5.5, and Claude Fable 5.1. This is a prefix check failure that returned no error.